In Anthropic's Claude for Manufacturing plugin, the custom-connector skill treats a connector's limits as seriously as its abilities when the connector is registered. It says the boundary is as important as the capability, since a downstream skill needs to know what it must ask for elsewhere. The registration also notes the refresh pattern, which may be real-time, polled at an interval, or tied to an export cadence, and spells out what that pattern means for anything time-sensitive that reads from the connector.